Savings in one place can make room for spending in another, because the cost limit in Claude latency optimization applies to the per-task total and not to each change. Moving to a smaller model or cutting output tokens might offset a lever that costs money, returning the total to today's cost or below. That possibility is what permits testing a paid lever under "no extra cost". Testing covers the most promising combinations alone and never goes beyond the budget the developer approved.